**Q: When Claude creates a TRES Finance rollup rule, it should fill the optional filters it doesn't need with `null`, right? And set some start and end date?**

Neither is correct as a default. The tres-rollup-rules skill in the TRES Finance plugin for Claude Code tells Claude to include only the optional filter fields that the user or the analysis actually set. Unused ones are left out of the `rule` object rather than sent as `null`.

Dates are also omitted by default. Leaving out `startDate` and `endDate` makes the rollup rule, which consolidates repetitive sub-transactions into one entry per interval, open-ended. Claude adds them only if the user wants the rule bounded.

One field is always set: `createdBy: "AI"`, which attributes the rule to AI in the audit trail.